# Worked example: strides and buffers for a 1280x720 Zoom frame

Suppose a Linux application using the Zoom Video SDK receives a YUV420 frame with `width` 1280 and `height` 720. The examples in the Zoom plugin's Video SDK Linux guide (Anthropic's knowledge-work-plugins repository) size their data as shown here. A stride is the length of one row in a buffer.

**libyuv conversion.** The guide's libyuv `ConvertYUV420ToRGB` is one call to `libyuv::I420ToRGB24`, passing each buffer with its stride and then `width` and `height`.

| Buffer | Stride expression | At 1280 wide |
|---|---|---|
| Y | `width` | 1280 |
| U | `width / 2` | 640 |
| V | `width / 2` | 640 |
| RGB output | `width * 3` | 3840 |

**Qt.** `QtVideoWidget`, a `QWidget` that is also an `IZoomVideoSDKRawDataPipeDelegate`, allocates `width * height * 3` bytes per frame, here 2,764,800. After conversion it wraps them in a `QImage::Format_RGB888` image with a cleanup function that deletes the buffer.

**GTK with Cairo.** The draw handler obtains its stride from `cairo_format_stride_for_width(CAIRO_FORMAT_RGB24, width_)` and passes it to `cairo_image_surface_create_for_data`. It then applies `cairo_scale` to fit the widget's allocated size, paints with `cairo_set_source_surface` and `cairo_paint`, and destroys the surface.

**SDL2.** `SDL_UpdateYUVTexture` receives the Y buffer with 1280 and the U and V buffers with 640 each, followed by `SDL_RenderClear`, `SDL_RenderCopy` and `SDL_RenderPresent`.

If the stream later drops to 640x360, the libyuv strides become 640, 320, 320 and 1920, and Qt's buffer shrinks to 691,200 bytes. The SDL2 renderer notices the changed dimensions, destroys its texture, and calls `SDL_CreateTexture` again with `SDL_PIXELFORMAT_IYUV` and `SDL_TEXTUREACCESS_STREAMING`, just as it did when no texture existed.